The IT manager of a regional museum has been asked to get a text embedding model onto the museum's AWS account so that staff can search exhibit descriptions by meaning. He has Voyage AI's AWS Marketplace listing open and wants to know what he will be agreeing to before he clicks anything.

The Claude Cookbooks embeddings guide spells out the subscription sequence. On the model package listing page he selects the model to deploy and clicks *Continue to subscribe*. That brings up the *Subscribe to this software* page, whose details the guide asks him to review carefully. He clicks "Accept Offer" only if both he and his organization agree with three things: the standard End-User License Agreement (EULA), the pricing and the support terms. Acceptance is part of subscribing, the first of two steps; deploying the model package is the second.